Since Tuesday's deploy, a pet-adoption site can no longer turn Claude's replies into messages. The only change was a PHP hook that measures the length of each reply before handing it on.

That hook is a middleware, the Anthropic PHP SDK's name for code that runs around every HTTP request. It reads the response body, and the SDK still has to decode that body afterward. A middleware that reads the body has two correct ways to finish: rewind the body, or return `$response->withBody(...)` with a new body.

The site's live chat needs separate care. It uses `$client->messages->createStream(...)`, which delivers Server-Sent Events, and a streaming body can't be rewound. For those requests the middleware must pass the body through unread, so the length measurement can apply only to the non-streaming calls made with `$client->messages->create(...)`.